**Staying healthy through an RDS failover with Claude apps gateway**

When Amazon RDS for PostgreSQL fails over, Claude apps gateway can continue to pass its health check if a grace period is configured. The optional key for this is `readiness_grace_seconds`, placed next to `postgres_url` in the `store` block of `gateway.yaml`. The example AWS deployment (a sample, not a supported production setup) shows `300` on a commented line, so uncomment it to use it:

```yaml
store:
  postgres_url: ${GATEWAY_POSTGRES_URL}
  readiness_grace_seconds: 300
```